**A screenshot settles nothing**

At a presentation design agency, a client emails a screenshot of a chart and asks whether the agency's Claude-based tool made it. A developer inspects the screenshot, finds no origin data, and drafts a reply saying no.

That conclusion isn't justified. On the Claude API, supported media files produced with the code execution tool and downloaded through the Files API carry a C2PA Content Credential, a signed manifest in the metadata. Screenshots remove it, as do re-encoding, format conversion, and tools that strip metadata. A missing credential therefore doesn't mean the file wasn't produced with Claude.

The developer should ask for the originally downloaded image and inspect it with any C2PA-compatible tool, such as the open-source c2patool command-line utility. An intact credential identifies Anthropic as the issuer and carries a timestamp.